The founder of an early-stage biotech is not yet ready to commit to a full study design. This month she only needs to understand the landscape around her compound, though she may want a complete document later.

The clinical-trial-protocol-skill, from Anthropic's life-sciences repository, offers two modes that match these two needs. Research Only Mode covers Steps 0-1: it collects information about the device or drug and then researches similar protocols. Full Protocol Mode covers Steps 0-5: it runs those same two steps and continues through writing the protocol sections and generating the final document.

The mode is selected from the main menu when the skill is invoked. For now she would choose "Research Only", which ends with the option to continue to full protocol generation or to exit.